**The symlink check and protected paths in Claude Code**

The symlink check resolves where a write requested by Claude really lands, and its result can change who approves the write. This matters in the Claude Code permission modes that route protected-path writes to the classifier model, such as `auto`. When the path Claude requested isn't itself protected but the check resolves it to a protected path (repository state or Claude's own configuration), Claude Code prompts the user instead of sending the write to the classifier.